Reviewing a pull request only when it touches critical files is a matter of narrowing the workflow trigger. In the "Review Critical Files" example for Claude Code Action, the watched sample locations are these:

```yaml
paths:
  - "src/auth/**"
  - "src/api/**"
  - "config/security.yml"
```

The list sits beneath `pull_request` in the workflow's `on:` block. Described in `docs/solutions.md` as "useful for compliance or security reviews", the mechanism is the `paths:` filter.